**Q: I'm the Owner of our Enterprise organization, halfway through Claude Science set-up, and it wants me to enable "Chat and Cowork unified." That only affects the few researchers I'm doing this for, right?**

Don't assume so. **Chat and Cowork unified** can go to your whole organization, not just the people who will use Claude Science. When the set-up flow in **Organization settings > Claude Science** asks you to turn it on, stop and check who gets it before you continue. This applies on both Team and Enterprise plans.

Once set-up of Claude Science (which is in beta) is finished, members go to claude.ai/science and select **Turn on Claude Science**, unless an Owner installed it for them.